Beatriz wants to tidy up how her court administration office hands out Claude access: adjust the seat count on one level and reorder the list so newcomers land somewhere else. She has put it off because she fears that clerks in the middle of their work will be shuffled to a different level overnight.

In Claude for Government, those two changes leave current seat holders alone. People who already hold a seat stay on their tier when a tier's **Limit** (its allocated number of seats) or **Sort order** changes. **Sort order** matters for joining members, where the last automatic rule picks the tier with a **Limit**, a free seat, and the lowest **Sort order**. The change Beatriz should plan carefully is mapping directory groups to tiers, because that can move some people who already hold a seat.